**What happens to the bill when a small model gets strategic help?**

The answer turns on the starting model. A team running Sonnet on complex tasks can expect total cost to hold about level or drop when Opus provides the guidance. A team on Haiku will pay more than before, though less than it would by replacing Haiku with a larger working model. These expectations are task-dependent, so test them on real work. The arrangement is Claude's beta advisor tool, with Sonnet or Haiku as executor and Opus as advisor.